**Following a model request through the Claude apps gateway**

A developer's request names a model, and several parts of `gateway.yaml` affect what happens to that name.

The catalog side is the `models` block, an optional list curated by the admin and served at `/v1/models`. It also translates a model's ID into the ID used by each upstream, the provider that handles inference. Some deployments cannot omit it: those on non-US or AWS GovCloud (US) Amazon Bedrock regions, those using Amazon Bedrock provisioned-throughput ARNs, and those routing to Microsoft Foundry deployment names.

The `model` value itself must be well formed, or the request fails at the gateway with a `400`. A missing or empty value returns `model is required` on gateway v2.1.228 or later. A value that isn't a string returns `model must be a string` on gateway v2.1.221 or later.

Permission comes from the `managed` block, whose policies match users by identity provider group or email domain. A policy's `availableModels` list is enforced on the server at `/v1/messages`, and a denied model gets a `400` whatever the client sends. An empty list blocks all models. The session's starting model, used before the developer chooses one, is checked as well, so each policy has to allow the model its sessions begin on.

A user who authenticates but matches no policy gets the gateway's defaults: the whole catalog and no managed settings. A final catch-all closes that gap:

```yaml
managed:
  policies:
    - match: {}
      cli:
        availableModels: [claude-opus-4-8, claude-sonnet-4-6, claude-haiku-4-5]
```

This is also the policy for organization-wide deny rules, since a group policy reaches only users whose token carries the group.